**Q: I'm new to this plugin, and the privilege log review has little bracketed labels after the authorities. What do they all mean?**

Those are source tags. The privilege-log-review skill, in the litigation-legal plugin of Anthropic's claude-for-legal repository, instructs Claude to mark every rule reference and authority in its output with where it came from:

- `[Westlaw]`, `[CourtListener]`, `[Trellis]`, `[Descrybe]`, or the MCP tool name: retrieved from a legal research connector.
- `[web search — verify]`: found through a web search.
- `[model knowledge — verify]`: recalled from training data.
- `[user provided]`: supplied by the reviewing attorney.

The label next to a citation therefore tells you whether it was pulled from a research tool, found on the web, remembered, or handed in by counsel.